**I'm building a prompt picker for my MCP client and have always shown each prompt's `name`. Some entries now carry a `title` too. Which goes in the menu?**

Show `title` whenever it exists. In a Model Context Protocol (MCP) 2026-07-28 `Prompt`, `name` is meant for programmatic or logical use, although past specifications used it as a display name. The optional `title` targets UI and end-user contexts: it is human-readable and easy to follow even for people unfamiliar with the domain's terminology. When a prompt has no `title`, fall back to displaying `name`. Given the fields below, your menu would read "Request Code Review".

```json
"name": "code_review",
"title": "Request Code Review"
```